**When a lower score means a better match**

In some vector database documentation, a score near 0 indicates that two embeddings are highly similar, and the number grows as they become less alike. A developer building retrieval-augmented generation (RAG) for Claude should notice that this runs opposite to cosine similarity, on which high values are the close matches. The score comes from subtracting cosine similarity from 1, an adjustment that makes the numbers easier to interpret in many contexts. Claude Academy's "Building with the Claude API" course gives its name as cosine distance.